A graphics programmer at a game studio already has an OpenGL engine and wants Zoom participants to appear inside its scenes. She needs to know what data arrives and in what form.

The self-rendered approach of the Zoom Meeting SDK for Windows, described in the partner-built Zoom plugin's Meeting SDK (Windows) skill in anthropics/knowledge-work-plugins, delivers what she needs. The SDK decodes video internally and hands the app raw YUV420 frames for each participant, as pixel data in Y, U and V planes, through this callback:

```
IZoomSDKRendererDelegate::onRawDataFrameReceived(YUVRawDataI420*)
```

The SDK also provides frame metadata: width, height and rotation. From there the app renders the frames with its own engine, which may be D3D11, OpenGL, Vulkan, GDI or another. She must convert YUV420 to RGB or BGRA for display, and she must call `StartRawRecording()` before frames flow.